**I want to search a whole Claude Code conversation with my terminal's own find, or read it in my editor. Any way to get the text out?**

The transcript viewer, which you open with `Ctrl+O`, has a key for each.

Press `[` to write the full conversation into your terminal's native scrollback. From there, `Cmd+F`, tmux copy mode, and other native tools can search it. Press `v` to have Claude Code write the conversation to a temporary file and open that file in `$VISUAL` or `$EDITOR`.

One condition applies to both keys: they require fullscreen rendering. If you aren't sure which renderer is active, run `/tui` with no argument.